**`onSessionJoin()` and `onSessionLeave()` in the Zoom plugin's cloud recording delegate**

`onSessionJoin()` and `onSessionLeave()` are two delegate overrides in the Windows Video SDK cloud recording example of the Zoom plugin (anthropics/knowledge-work-plugins). The first starts a recording, provided `CanStartRecording()` succeeds. The second calls `StopRecording()`, but only when `IsRecording()` is true. All of these methods belong to `RecordingManager`, the example's wrapper class, held in `m_recordingManager`.

```cpp
void onSessionJoin() override {
    // Start recording when session begins
    if (m_recordingManager->CanStartRecording()) {
        m_recordingManager->StartRecording();
    }
}

void onSessionLeave() override {
    // Stop recording before leaving
    if (m_recordingManager->IsRecording()) {
        m_recordingManager->StopRecording();
    }
}
```